A dashboard at a résumé-review service shows Claude spending one hundred times higher than the invoice. The developer had summed the right field but read it as dollars. In the Usage and Cost Analytics API, the `amount` field of the cost endpoint is in cents, so a total of 12000 means $120.

The dollar profile comes from this request, made over the same date range as the matching read of `GET /v1/organizations/analytics/usage`:

```
GET /v1/organizations/analytics/cost
  group_by[]=model
  group_by[]=cost_type
  group_by[]=token_type
```

Summing `amount` across the returned rows gives the spend in cents, broken down by model, kind of charge and kind of token. Keeping both ranges identical lets the money line up with the token counts. The call is a report read that consumes no tokens, and it requires a credential that individual accounts lack.